**One brand locked out after a deletion**

Amara, who runs IT for a hotel group, deletes an old Okta connection from the Claude parent organization. The main brand, on Microsoft Entra, carries on normally. Staff at a boutique brand with its own email domain can no longer sign in.

Their domain was routed only to the deleted identity provider, a single sign-on (SSO) application. When an identity provider is deleted, its domains keep their Require SSO settings, unless it was the last identity provider with SSO connected. Entra was still connected, so the boutique domain still requires SSO but has no identity provider with SSO set up. Its users can't sign in until the domain is routed to another one.

Amara routes it on the **Domains** page, in the **SSO sign-in at** column. Multiple identity providers are in beta for parent organizations enrolled in centralized management, on Enterprise plans and Claude Platform.